Hannah has just taken over administration of her company's Jira Cloud site. The facilities team's tickets move through different stages than the engineering team's, and she wants to see how each project is set up without clicking through settings.

Two endpoints in the Jira Cloud REST API answer this, both listed by the jira-api skill in Anthropic's claude-tag-plugins repository. The workflow definitions themselves come from `GET /rest/api/3/workflows/search`. Which workflow scheme a given project uses comes from `GET /rest/api/3/workflowscheme/project`, called with the `projectId` param.

```
GET /rest/api/3/workflows/search
GET /rest/api/3/workflowscheme/project?projectId=...
```

She runs the second call once for the facilities project and once for the engineering project to compare their schemes, and reads the first call's results for the definitions.